Several skills in Anthropic's Small Business plugin write in the business owner's name, and all of them need to sound like that one person. The plugin handles this by learning the owner's voice a single time, from real samples, and keeping the result in one place for those skills to reuse. That place is the file `small-business/shared/voice-profile.md` in the anthropics/knowledge-work-plugins GitHub repository.